Two brothers who run a print shop disagree about their job-preparation agent. One wants every action confirmed, and the other wants no interruptions. Their developer is looking for a middle setting and worries that it will add to the bill.

Claude Managed Agents (beta) offers one: the `auto` permission policy, which is the policy to use for most tools. For each tool call, the server determines whether to allow it, deny it, or ask you. On Anthropic-hosted Claude Managed Agents, these checks aren't billed. In Python, the agent toolset entry in `tools` looks like this:

```python
{
    "type": "agent_toolset_20260401",
    "default_config": {"permission_policy": {"type": "auto"}},
}
```

The first brother should know that `auto` can run a call without approval. If a person truly must confirm each one, the policy is `always_ask` instead.